Before a team meeting, a startup's office manager is asked which of the company's tools can show up as working apps inside Claude rather than as text replies. He had planned to connect each one and test it by hand.

Claude's Connectors Directory answers this faster. Connectors that display live apps in a conversation are called interactive connectors, and the directory marks them with an "Interactive" badge. They include Amplitude for analytics dashboards, Asana for tasks and project boards, Box for documents and files, and Canva for creating and editing designs. Clay manages contacts and outreach, Figma is for reviewing and annotating designs, Hex explores data and notebooks, and Slack drafts and sends messages. Anthropic is adding support for more interactive connectors over time, so the manager should check his company's tools against the badges in the directory.